**Who reviews Safety Cases once a workspace uses your bucket?**

Your own team reviews a workspace's Safety Cases under Enterprise Frontier Safeguards (in beta), since the feature needs Anthropic's review switched off. How you get there depends on the tool. A save in the Claude Console with your bucket selected makes the switch, within up to 2 hours. An Admin API request has to state it explicitly with type `disabled` in `inference_data_privacy.human_review`, because naming the bucket isn't enough. The setting being turned off in both cases is Anthropic Human Review.